**Adding context to examples**

Adding context to an example means explaining, inside a prompt for Claude, why the sample output is ideal. The explanation is brief and goes right after the closing `</ideal_output>` tag, the XML tag that ends the sample answer. It gives even better results than the example alone because it reinforces the specific qualities that make the output valuable. For a meal plan example, the ending could read:

```
</ideal_output>
This meal plan is well-structured, provides detailed information on food choices and quantities, and aligns with the athlete's goals and restrictions.
```